**Deployment: the scheduled form of a Claude Managed Agents job**

A deployment is the object that runs a Claude Managed Agents job on a timetable. It comes from `deployments.create()`, which takes a `schedule` and `initial_events`. A session, meaning one run of the hosted agent, is created autonomously at each firing of the schedule. Because the deployment starts these sessions itself, the application skips the per-session kickoff entirely and does not send `user.define_outcome` or `user.message` to get each scheduled run going.